To capture microphone audio for spoken prompts, Claude Code relies on a native module built in for Windows, macOS, and Linux. A Linux machine that fails to load the module still has two other routes for voice dictation: Claude Code turns to `arecord`, part of ALSA utils, or to `rec`, part of SoX. On a Linux system with neither tool, running `/voice` shows a command for installing what is missing through the package manager.